Agent Approval Check is a GitHub Action kept in the `agent-approval-check` directory of the anthropics/claude-code-action repository. It requires a set number (N) of human approvals on any pull request that contains commits authored by an AI agent. Claude and Claude Code count as agents, and so does any other bot identity the repository owner configures. Pull requests with no agent activity are unaffected. According to its README, this is the same gate Anthropic runs internally on every agent-authored PR.